Five payload fields are named when a Zoom Meeting SDK signature comes under review during triage:

```
mn
role
iat
exp
tokenExp
```

The developer is asked which payload fields they used, and is also asked for the server-side code that generates the signature. Both requests belong to the inputs step of "Meeting SDK Triage Intake (What to Ask First)", a reference file in the partner-built Zoom plugin for Claude.